Years ago, the company behind a language-flashcard generator set up its Anthropic organization under a legacy zero data retention (Legacy ZDR) arrangement, and Claude Opus 5.5 has run there ever since. A developer is scheduling a Friday cutover to Claude Fable 5.2 and expects to edit only the model ID.

An account-level step has to come first. Claude Fable 5.2 requires 30-day data retention and isn't available under Legacy ZDR unless Anthropic expressly authorizes it. If the organization or workspace stays as it is, each request to `claude-fable-5-2` on the Claude API comes back as a 400 `invalid_request_error`.

There are two routes, and either belongs before the switch. The team can enable 30-day retention for a workspace and send the Claude Fable 5.2 traffic through it, or it can contact its Anthropic account team. The model ID change follows after that.